A request diff, meaning a comparison of two consecutive Claude API requests, is an unreliable predictor of preserved-thinking breaks when each model has its own `system` prompt. It can err in both directions: it may flag a pair of requests that the API accepts, and it may pass a pair that the API rejects. In a harness with per-model prompts, the diff's verdict on a model switch is only a lead. It has to be confirmed with a probe, which tests the requests against the API itself.